Priya tests a travel booking site and is building a harness in which Claude fills in a search form. A tool call arrives asking her code to enter a city name, and she needs to know what to read from it and where the characters should go.

In the Claude beta Messages API, this is the browser toolset's `type` tool, and its input is `BetaBrowserTypeInput`. The tool types a literal string at the current focus, so the input names no target position. The required `text` string holds the text to type. An optional `tab_id` picks the tab to act on, and the active tab is used when it is omitted.

```json
{
  "type": "tool_use",
  "id": "call_1",
  "name": "type",
  "toolset_name": "browser",
  "input": { "text": "Lisbon" }
}
```

For this call, Priya's harness enters "Lisbon" wherever the focus sits in the active tab.